**Turning off screenshots and open-file attachment in Claude Desktop on macOS**

In Quick Entry and in @-mentions of an app's window, Claude Desktop on macOS can take screenshots, which involves the Screen Recording request, and can attach the file open in another app, which involves the Accessibility request. Administrators of third-party deployments gained a switch for each in v3.6556.1 (2026-10-22). To remove screenshots and the Screen Recording request, give `quickEntryScreenshotsEnabled` the value `false`. To remove the file attachment and the Accessibility request, do the same with `quickEntryFileSharingEnabled`.